Does Claude log in to a virtual machine to control it? With the computer use tool, it does not, since no direct connection exists between Claude and the computing environment. Claude only emits requests, such as a `left_click` at a coordinate. Those requests are received, turned into real actions in the sandbox, and answered with captured results like screenshots and command outputs. All of that handling is done by the developer's application, which is why `computer_toolset_20260801` is described as a client toolset.